Two editors at a crossword publisher press "check clues" within a fraction of a second of each other. Both requests to the Claude API open with the same long house style guide, marked for reuse, yet both report the guide under `cache_creation_input_tokens`, the usage field that counts tokens written to the cache.

The explanation is a timing rule of prompt caching, the feature that stores a prompt's opening portion (its prefix) up to a `cache_control` marker. An entry cannot be read while it is still being written. It becomes available only once the first response that creates it begins streaming. The second editor's request arrived before that moment, so it found nothing and paid full price. Had it been sent after the first response's opening token, it would have read the entry. The first response does not have to finish.